**Q: Does it matter which non-zero code my Claude Code `spawn-runner` hook exits with? I assumed a failure is a failure.**

It matters. For on-demand runners in self-hosted environments (public beta, Team and Enterprise plans), the exit status of the hook that submits each runner's workload decides what happens to the session:

- **Exit 0** means the workload was submitted.
- **Exit 1**, or a hook still running when `--hook-timeout` ends, is a retryable failure. The session backs off and is re-offered. After 10 failed requests in a row, it is blocked as with exit 2.
- **Exit 2 or higher** is non-retryable. The session is blocked from spawning again until a user sends it a new message or an Owner selects **Retry** on it in the environment's **Activity** tab.